**Organization administration from C# as of 2026-09-30**

An administrator who wants per-user usage and cost reports, RBAC (role-based access control) groups and roles, spend limits, Claude Enterprise analytics, or Plugins and Plugin Marketplaces finds them in the Admin API. The Anthropic C# SDK picked up all of these in one release on 2026-09-30. In that release, numbered 12.52.0, the Organization API endpoints also reached general availability.